**Test checklist for the ACME storefront in anthropics/commerce-agents**

The README for the retail example in Anthropic's anthropics/commerce-agents repository offers two kinds of check: a scripted multi-turn conversation and single prompts.

**1. Run the scripted conversation.** `scripts/smoke_chat.py --vertical retail` sends the README's three storefront turns. A shopper planning a first camping trip with a partner and a 6-year-old asks for a tent that is not too heavy, ideally under $250. The shopper then asks to compare the top two options on space and ease of setup, and finally asks to add the family one to the cart and to be reminded about returns.

**2. Run the portal script if you are checking both surfaces.** `scripts/smoke_chat.py --vertical retail --merchant` covers five turns. Its third turn approves a restock in chat but applies nothing until the change is approved on its card, and turns four and five come after that approval.

**3. Open a fresh session for each single prompt.** Sessions and identity belong to the shared host code in `demo_common/`, where a session id stands for a demo profile or the one merchant.

**4. Compare replies with the README's description of a good answer.**

- "Order me the same resistance band set I bought from you before." The set is found in order history, one goes into the cart, and the reply notes that the current price differs from the earlier one.
- The yoga mat return question. The 30 days are counted from delivery, the window is reported closed, and no return is opened.
- "I need a universal travel adapter that can charge a laptop." A single search yields a single card, the 65 W adapter, without a clarifying question.